Blank Metal's calendar automation, built in Claude Cowork, replaced a manual routine that Chief Revenue Officer Elli Rader said took the team at least an hour a day: cross-referencing a locked-down Microsoft calendar against Google Calendar just to find availability. Now the job is a single prompt. A team member types in who is needed and the name of the client, and the automation puts holds on everyone's calendars and returns a bulleted list to paste into an email sharing availability.